A travel-planning chatbot runs on Claude Sonnet 5. When a traveler switches from budget to luxury mode, the developer wants to give Claude fresh instructions without paying to reprocess a long itinerary discussion.

The usual Claude API technique is a mid-conversation system message: a `{"role": "system"}` entry appended to `messages`, which leaves the prompt cache's stored prefix matching. Claude Sonnet 5 does not offer it.

On this or any other model without support, two routes remain. One is migrating the chatbot to a model that supports mid-conversation system messages. The other is editing the system prompt or tools directly and accepting that the cache is invalidated from that level onward. Because the hierarchy runs `tools`, `system`, `messages`, a system prompt edit keeps the tools cache and loses the system and message caches, while changing a tool definition invalidates all three.